# How the Linear × Claude Managed Agents Bridge Works

The `managed-agents/linear` directory of the anthropics/claude-quickstarts GitHub repository contains a webhook bridge between the Linear issue tracker and Claude Managed Agents. The bridge is stateless. When Linear sends an `AgentSessionEvent`, the bridge creates a Managed Agents session and attaches routing metadata to it. The `session.status_idled` webhook later signals that the run has finished, and the bridge posts the reply to Linear by calling `createAgentActivity`.

Two commands bring it to life, both run from the quickstart directory. The first provisions the agent with the `ant` CLI (version 2.0 or later), and the second starts the server:

```bash
ant apply --yes agents environments
bun run dev
```

Provisioning builds the agent from `agents/linear-assistant.md` and the environment from `environments/linear-assistant.yaml`. Their IDs are written to `claude-lock.json`, where `src/resources.ts` picks them up. Running the command again pushes file edits onto those same resources.

The project also carries written guidance for Claude. Its `skill.md` file holds the ordered setup checklist, a debugging table, and the known gotchas: workspace-scoped webhooks, `actor=app` OAuth, the 10-second ack rule, retrieve-then-filter, and the open install endpoint. The project's CLAUDE.md directs Claude to read that file and take the user through it one step at a time.

Before that, CLAUDE.md has Claude invoke the `/claude-api` skill whenever a user asks to set up, fix or debug the bridge. The skill loads the full Managed Agents API reference, covering agents, sessions, environments, events, webhooks, outcomes, multiagent, vaults and memory stores. Claude is to treat it as the source of truth for every SDK call it writes or edits and is told not to guess field names.